Editing one metadata entry on a vault credential doesn't require resending the others, because the Claude API keeps every key that an update leaves out. Leaving a key out therefore doesn't remove it; deletion takes an explicit null. A string value creates the key or overwrites its current value. Removing a key named `team` looks like this:

```json
{"metadata": {"team": null}}
```

This patch behavior belongs to the `metadata` parameter of the beta Update a Credential endpoint, `POST /v1/vaults/{vault_id}/credentials/{credential_id}`.